A deal has dragged into its third month, and the peer valuations in Daniel's spreadsheet date from the first week. Whenever markets move, he looks up each public company again and retypes its multiple.

Claude can do this refresh through a connector, which gives it access to a financial data provider. Once S&P Capital IQ or Daloopa is connected, Claude can refresh comparable company multiples without manual updates. Comparable companies, or comps, are the public peers used to benchmark a valuation.

Daniel finds the provider by browsing the connector library in Claude's settings and enables the connection. After that, a single instruction is enough:

```
Pull latest healthcare SaaS comps and update the valuation sheet.
```

Repeating the request keeps his benchmarking current as public market multiples shift.